Fine-grained tool streaming is offered by every Claude model, so model selection is not a step in adopting it. The feature streams a tool's input as it is generated, unbuffered and unvalidated. Turning it on takes a streaming request and one field on a user-defined tool, shown here as a Python tool definition:

```python
{
    "name": "get_weather",
    "description": "Get current weather for a city",
    "eager_input_streaming": True,
    "input_schema": {
        "type": "object",
        "properties": {"city": {"type": "string"}},
        "required": ["city"],
    },
}
```

Guard the parse of the accumulated input, since it might be partial or invalid JSON.